**Could the wrong credential explain a missing eligibility list?**

*We keep separate organizations, one of them internal. Requesting the newest version of the Enterprise Frontier Safeguards (EFS) eligibility list gives a 404 error.*

It could. For that 404, or for an empty `data` list, start by checking that the credential isn't from your internal organization. Next, confirm that your organization is approved to offer EFS and has accepted the EFS terms. The download needs both, so approval alone or accepted terms alone won't do. If the error remains or the list is empty, ask your Anthropic account team.

One setup is an exception: when your customers apply to Anthropic directly, your platform doesn't get the list, and the 404 is expected and needs no fix.